A plant manager notices that the morning report draws on a merged workbook and also on three separate system files. He asks whether the report is checking one against the other because it distrusts the merge.

It is not. In the claude-for-manufacturing plugin, the `daily-production-report` skill reads the consolidated dataset (the joined workbook emitted by `data-consolidate`) as its primary input, and it reads the plan, output and downtime exports alongside it. The dataset's contract says plainly that this "is not a second opinion." Each input supplies something different. The dataset gives the report its freshness picture and the mismatches already classified. The exports give it rows at their native grain. The contract treats this as a different case from `root-cause-capa` and `ncr-writeup`, which go to raw exports for sensor traces or for values as recorded.